Tomorrow's farmers' market needs its stall map notes emailed to vendors tonight. An agent has written them as Markdown, but the call that lists one session's files keeps returning an error.

Claude Managed Agents (beta) has a stopgap for when `scope_id` filtering is unavailable, whether because the endpoint errors or the SDK is older than `@anthropic-ai/sdk` 0.88.0 / Python `anthropic` 0.92.0. Send the session a follow-up `user.message` asking the agent to use its `read` tool on the outputs:

```
Read each file under /mnt/session/outputs/ and return its contents.
```

The file bodies stream back as `agent.message` text, which the app can save or email. Two limits apply: the method works for text files only, and the returned content costs output tokens. It serves to unblock the evening's job, while `files.list` with `scope_id` followed by `files.download` remains the primary retrieval path.